**Right now I download the entire Compliance API Activity Feed and filter it in my own code. Can the server do that part?**

Yes, `GET /v1/compliance/activities` filters in four ways:

- **Organization:** `organization_ids[]`. A request using it leaves out activities that belong to an account.
- **Actor** (who or what performed the activity): `actor_ids[]`.
- **Activity type:** `activity_types[]`, such as `claude_chat_created`. The feed produces hundreds of distinct types.
- **Time:** the dotted sub-parameters `created_at.gte`, `created_at.gt`, `created_at.lte`, and `created_at.lt`.

The three parameters ending in brackets are repeatable, and you pass them once per value. Two types, for example, look like `activity_types[]=claude_file_uploaded` followed by `activity_types[]=claude_chat_created`.